**The bug-fix starter for Claude Tag**

The Claude Tag starter prompt for fixing a bug from Slack is:

```text
in acme/data-pipeline, reproduce the bug in this thread, fix it, and open a draft PR
```

It names the repository, `acme/data-pipeline`, which you replace with your own. It also names the deliverable, a draft pull request. Between those, it asks Claude to reproduce the bug described in the thread and then fix it.